A wrapper script, or anything else that redirects the standard error of `ssh`, cuts Claude Desktop off from its SSH sign-in helper, which displays password, one-time code and passphrase prompts from the OpenSSH client. Look at the program set in `sshClientPath`, or at the first `ssh` found on the user's `PATH`, and alter it so that standard error passes through unchanged. The helper's error card reports this under `What failed:` as `it cannot reach Claude because ssh's stderr is redirected, for example by a wrapper script`.